**Told to run a command that isn't there**

Hannah, an operations coordinator, works in a Cowork session on her own machine in the Claude Desktop app. A connected service rejects its credential, and the error ends with `run /mcp to reconnect`, a command she can't use.

`/mcp` isn't available in Cowork. Before v2.1.302, Cowork sessions showed those endings anyway; from that version the messages read:

```text
MCP server "<name>" rejected the credential from its headersHelper (check the helper, then start a new task or chat)
MCP server "<name>" rejected the Authorization header in its config (update it, then start a new task or chat)
```

Either wording has the same fix. If the message names the `headersHelper` script, Hannah checks that it returns a credential the MCP server accepts. If it names the header, she updates the `Authorization` value under `headers` in that server's configuration. Then she starts a new task or chat in Cowork.